**Promptable and non-promptable offerings on Claude Platform: what the end customer can do**

Claude Platform sorts products built on Claude into two classes, promptable and non-promptable. The useful question is practical: what can an end customer (the person using the developer's product) ask for, and what comes back? Anthropic's example products are typical versions only. A real product may work differently, so each developer classifies by their own end customers' abilities, and a small product decision can move the answer.

Several products are typical promptable cases. With a coding assistant, the customer describes whatever feature, fix, or script they want and receives code and explanations. A general-purpose assistant takes any question and shows Claude's answers as written. Building that assistant for a single profession does not change its class, because the customer can still ask anything and see Claude's unaltered reply.

Non-promptable offerings restrict the instructions, the output, or both. Two examples have fixed output. In the first, a customer browses a catalog and reads product descriptions that were written from the developer's product data. In the second, a customer submits a transaction and gets an expense category chosen from the developer's list. A fraud check is narrower still: the customer makes a purchase and the result is "Approved" or "declined". It is non-promptable because its instructions and its output are both limited.

The product's label therefore settles little. A developer who calls a product an "assistant" still has to look at which requests it accepts and which results it can show.